**What an agent can do out of the box in Claude Managed Agents**

Claude Managed Agents, a beta feature used under the header `managed-agents-2026-04-01`, gives Claude a set of built-in tools that it can call on its own initiative while a session runs. The developer decides which of them exist for a given agent by listing them in the agent configuration, specifically in the `tools` array supplied when the agent is created.

These built-in tools are packaged as one agent toolset with eight members:

| Name | Purpose |
| --- | --- |
| `bash` | Runs bash commands in a shell session |
| `read` | Reads a file from the sandbox filesystem |
| `write` | Writes a file to the sandbox filesystem |
| `edit` | Replaces a string inside a file |
| `glob` | Matches file names quickly with glob patterns |
| `grep` | Searches text with regular expressions |
| `web_fetch` | Retrieves content from a URL |
| `web_search` | Searches the web for information |

A single entry in `tools` brings in the whole set:

```json
{ "type": "agent_toolset_20260401" }
```

Once that entry is present, all eight tools are on by default, so there is no need to list them one at a time.

Tools can produce more text than is practical to hand to the model directly. When any tool output goes past 100,000 characters, which is about 25,000 tokens, Claude Managed Agents saves it to a file in the sandbox automatically. The model is given a shortened preview along with the path of that file, and it can read the complete content from there.